A managed deny rule like `Bash(rm *)` or `Read(path)` can bind more than the model in Claude Code. For an organization under HIPAA, a call by a mod (plugin) or a settings hook that such a rule covers, content included, is matched the way the model's call would be. The reach has limits: shell forms that merely prompt a question to the model's user stay outside it, as do other rules that a tool enforces only during its run. A covered call shows up to the `hipaa-default` mod as a `ceiling` of `deny`.